**What a new operator service account needs**

The new operator service account of a Linked billing app takes over as the only account that can bill linked customers. To recover after making that change in the Claude Console, confirm that the back end authenticates as the new account and that the account is a member of the app's default workspace. Then link again every customer whose OAuth tokens the back end uses. Customers billed only as the operator service account require nothing further. Linked billing is in beta under Claude Platform OAuth.